`inference.credentials.assertion.auth.type` says how a self-hosted Claude Managed Agents server authenticates to the assertion callback, the HTTP endpoint that returns a signed assertion for model gateway credentials. It is required with `inference.credentials.supplier: oauth_exchange`. The value `mtls` requires `cert_file` and `key_file`, the paths of the client certificate and its private key. The value `bearer_file` requires `token_file`, the path of a file holding the bearer token.

```yaml
inference:
  credentials:
    assertion:
      auth:
        type: mtls
        cert_file: /path/to/client.crt
        key_file: /path/to/client.key
```